**Q: Surely converting messages into my own typed classes and back is lossless? The conversation reads identically afterwards.**

Reading identically isn't the test. On Claude API models with preserved thinking, such as Claude Fable 5.2 and Sonnet 5.5+, the API checks each `thinking` block against the conversation you send and tolerates only a limited set of differences. A round trip through ORM objects, dataclasses or a "normalize" pass is where drift creeps in: interior whitespace changes, numbers get reformatted, keys get coerced, and content flips between a string and a block shape. Such drift can act as an edit, dropping later reasoning or failing the request.

Store the wire bytes, meaning requests as sent and responses as received, and echo those instead of rebuilding history from your domain model.